**Q: Is the HIPAA settings example for Claude Code already as locked down as it gets, or can I go tighter?**

You can go tighter. The README for `examples/settings/settings-hipaa.json` in the anthropics/claude-code repository says the file favors a working developer setup over the tightest possible one, and it lists optional changes.

One is lowering `cleanupPeriodDays`, the retention period for local session data, from the shipped 30 days to something like `7`. Another is emptying `sandbox.network.allowedDomains`, the list of hosts that sandboxed commands can reach, so that they reach no host at all. That second change has a cost: `git` against your organization's Git host and package installs then fail inside the sandbox.